Every new hire at Kenji's publishing company spends part of the first morning adding the same hosted ticketing connector to Claude Code by following a wiki page. Kenji, an Owner of the organization, wants it delivered centrally without touching each laptop.

The `managedMcpServers` key does this through Claude Code server-managed settings, which Team and Enterprise organizations edit on claude.ai. It provides remote MCP (Model Context Protocol) servers to members, and it needs Claude Code v2.1.259 or later.

Kenji should check the connector's transport first, because `managedMcpServers` accepts `http` and `sse` servers only. The key also differs from a `managed-mcp.json` file, which takes exclusive control and can't be distributed through server-managed settings. `managedMcpServers` doesn't take exclusive control in that way. For allow and deny policy, Kenji can deliver `allowedMcpServers` and `deniedMcpServers` in the same server-managed configuration.